Three actions let a Kubernetes deployment of self-hosted Claude Managed Agents trust your own certificate authority when `server.trustedCA.configMapName` has no value. Load the certificate file `ca.pem` into a new ConfigMap, point `server.trustedCA.configMapName` at it, and restart the server. The ConfigMap is named `cma-trusted-ca`, and this command creates it:

```bash
kubectl -n cma-server create configmap cma-trusted-ca --from-file=ca.pem
```